Asking what a team already knows returns a verdict first, followed by facts, notes and teammates' work, when the question goes through a particular KoalaFix tool. Saved facts and notes are left unedited by the lookup. Three other things can happen: what was read is logged, the asker's own work leases are extended, and repeated unanswered team searches can be flagged. In KoalaFix, a shared memory connector for software teams in the Claude marketplace, this tool is `recall`.